"Does holding our own encryption key force us to host the storage too?" The question comes from a developer of a brewery's batch-log assistant who is weighing two ways to run Claude's most capable models.

It doesn't. Two options on Claude Platform store Sealed Safety Data (prompts, responses, and model reasoning), and each can encrypt it using either the customer's key or an Anthropic-managed key.

With Enterprise Frontier Safeguards (EFS), the beta Zero Data Retention offering, the data goes to the brewery's own bucket. The brewery's key is the recommended choice there, and an Anthropic-managed key is also allowed. With Anthropic managed, the default, the data stays in Anthropic-managed storage, and Enterprise Data Controls covers the key, which lets the brewery use a customer-managed key without providing a bucket. A workspace set up that way is not on EFS.